A fan-subtitling tool caches a long glossary of character names and translates episode lines with Claude Haiku 5.5. After a declined line, its code resends the conversation to a different Claude model, and the developer wonders why writing that model's cache is charged in full.

The charge is expected. Some Claude models support fallback credit, which a retry redeems with a token, but a Claude Haiku 5.5 refusal brings none. The retry therefore pays the full price of writing the new model's cache.

Having no token also means the retry may go to any model, with no permitted list to respect. Earlier `thinking` and `redacted_thinking` blocks can stay or be removed. Keep them when the chosen model can read them, which matters here because some models do read Claude Haiku 5.5's blocks.